**Q: I'm the supervising professor for our clinic. I assume I run `/ramp` first so the legal-clinic plugin gets configured for us?**

No, `/ramp` is not the professor's command. In the legal-clinic plugin of Anthropic's anthropics/claude-for-legal repository, the audience for `/ramp` is students, and the skill states that professors don't run it. A professor sets up the clinic with `/cold-start-interview`, written in full as:

```
/legal-clinic:cold-start-interview
```

That setup step is where the professor uploads the handbook, filing guides and local rules. The `/ramp` skill depends on it, because it teaches those materials to new students. The professor's setup comes first, and students run `/ramp` afterward for their semester onboarding.